**Is there a complete reference for the MCP Apps SDK?**

*Hi, fairly new here! I followed a walkthrough and built a little MCP App in TypeScript with the `App` class from `@modelcontextprotocol/ext-apps`. I've only seen `connect()`, `ontoolresult` and `callServerTool()`. Surely there's more? Where do I look the rest up?*

There is more, and the place to look is the MCP Apps API documentation at https://apps.extensions.modelcontextprotocol.io/api/. It is the full SDK reference, with the API details for developers building MCP Apps, the interactive UI applications of the Model Context Protocol. Beyond the three members you have used, the `App` class provides methods for logging, for opening URLs, and for updating the model's context with structured data from your app. The API documentation is where to read about those.